**One colleague administers our Claude Console organization and a different colleague manages our connector's listing on claude.ai. Does that split work for setting up Claude sign-up?**

It falls short at testing and review. For those stages, sign-up with Claude from a connector (a Beta Service) needs a Console Admin who also manages the connector's listing on claude.ai, using the same Claude account in both places. Two people who each hold one half don't meet that condition, so one of you needs both roles on a single Claude account.

Two more prerequisites concern access and ownership. The setup takes the Admin role in a Claude Console organization, and you need a homepage on a domain that you can prove you control.